**Strict validation is good practice, right? My open-source Claude API wrapper throws on any option it doesn't know.**

Here it has a side effect. Preserved thinking can return a 400 when the history before a replayed `thinking` block was edited, and callers recover by choosing to drop the invalid block, using the `thinking-binding-controls-2026-08-01` beta and this setting inside `thinking`:

```json
{"block_binding": {"prefix_mismatch_behavior": "drop_block"}}
```

An options schema that rejects unknown keys stops your users from making that choice, so forward `thinking.block_binding` unchanged.

Check your error handling too. The wrapper shouldn't hide the 400. If it catches the error, strips the thinking and retries on the caller's behalf, it should write a log entry saying that it did.